The head of digital at a museum has years of exhibition text stored in Contentful. He wants an AI agent to do real work on that content, and he asks what would let an agent reach it at all.

The Contentful Remote MCP App is what he is looking for. According to the Contentful MCP listing in the Claude marketplace, the app makes Contentful spaces accessible to AI agents, enabling them to perform content management operations. The tools listed for the plugin show what kind of operations these are: create_entry, archive_entry, delete_asset and create_content_type are among them.

To get there, the museum first installs the app in the Contentful environment the agent will work in, since the Remote MCP server cannot be used within an environment until that is done.